When deciding which Claude API calls need `user-profiles-billing-2026-10-01`, inspect the request body. That value is the beta header for Linked billing, the beta feature through which customers cover usage in your product from their own Claude organization. The requirement follows a single field, `billing_policy`. Calls that carry it need the header, and calls that leave it out, such as internal test requests that you pay for and send without the field, don't.